A `next_page` value of `null` marks the end of the list when you page through Claude API user profiles with `enforcement_status[]=restricted` and `enforcement_status[]=banned` to find open enforcement actions. Page size carries no such meaning. A response might hold fewer profiles than `limit`, or none at all, while more pages remain, so continue requesting pages for as long as `next_page` isn't `null`.